A wine-pairing chatbot on Claude Opus 5.5 sometimes rewrites a diner's first message, and its developer wants direct evidence of whether such requests get rejected. A small probe of the preserved-thinking check supplies it. That check validates replayed `thinking` blocks against the history that produced them.

The developer takes a history generated by Claude Opus 5.5 itself, the model that the code targets, and edits it so that a thinking block follows the edit. The request carries the `thinking-binding-controls-2026-08-01` beta header and omits `prefix_mismatch_behavior`. The unedited history is sent too, for comparison. Three results are possible:

- A 400 that the unedited request does not get means the error was returned.
- `thinking_mismatch_allowed` entries mean the request got no error.
- An empty array proves nothing.

On Claude Opus 5.5 with the field unset, one result promises nothing about later requests.